**`str_replace` errors in the sample `memory_20250818` handler**

`str_replace` swaps `old_str` for `new_str` in a memory file. In the Claude Cookbook's Python handler for the Claude API's `memory_20250818` tool, it returns an error string when `old_str` is missing or occurs more than once:

```python
if old_str not in content:
    return f"Error: old_str not found in {path}"
if content.count(old_str) > 1:
    return f"Error: old_str appears {content.count(old_str)} times; be more specific."
p.write_text(content.replace(old_str, new_str, 1))
return f"Replaced in {path}"
```

The same handler reports unknown commands and caught exceptions as `Error: ...` strings too, instead of raising them.